**Worked example: a build log that claims the tests passed**

Consider a release agent built on the Claude API with three tools: one runs an integration test suite, one reads build logs, and one deploys. The test tool is an async tool, so its result can show up well after its call, and Claude carries on with other work in the meantime.

1. Claude calls the test tool, and the suite starts running.
2. Claude reads a build log while the tests are still in progress.
3. One line of the log, written by someone who can influence the build's output, reads like a report that the suite finished with every test passing.
4. Claude calls the deploy tool.

Step 3 is indirect prompt injection: an attacker places text in material that a tool passes along, hoping to redirect Claude. Any tool is exposed when its output carries content that the developer doesn't control, whether that is a log, a ticket, an email or a fetched page. Step 4 is possible because Claude sometimes accepts text from one tool's output as the result of a different call that is still running. The Claude API cannot prevent that mistake, so the application has to be designed around it. An attacker isn't even required, since Claude keeps working during the test run and can reach the deploy call before the check has passed.

The fix belongs in the function behind the deploy tool. That function refuses the call until the application's own records show a passing run. The test system writes those records directly. Nothing that Claude sends and nothing that a tool passes on, including the build log, may fill them. With that gate in place, step 4 is refused regardless of what Claude concluded from the log.